**Joining your desk session from another device**

To pick up a Claude Code session running on your computer from a phone or a second computer, choose whichever entry point is closest. From a browser, enter the URL that Claude Code shows. From a phone, point the camera at the QR code to land in the Claude app; if the session was started with `claude remote-control`, spacebar shows or hides that code. Without either, look up the session's name in the list at claude.ai/code or in the Code tab of the Claude mobile app. All three require that Remote Control is active for that session.